**How do I control whether a Claude Managed Agents agent needs my go-ahead before using a tool? And does that reach the tools I wrote myself?**

Set a permission policy, written as `"permission_policy": {"type": "..."}`. Three types exist. `always_allow` runs calls automatically, `always_ask` holds them until you approve, and `auto` has the server evaluate each call.

```json
{ "name": "edit", "permission_policy": { "type": "always_ask" } }
```

Policies cover the prebuilt agent toolset, MCP toolsets and custom tools alike. Custom tools come with a catch, though. Your application is what executes them, so it has to act on the outcome itself. When an `agent.custom_tool_use` event arrives, read its `evaluated_permission`; if the call is allowed, run the tool and return a `user.custom_tool_result` event.